Enterprise Frontier Safeguards (EFS), in beta, ties Transcripts and Safety Cases together in customer-owned storage. Transcripts are readable copies of prompts and responses, and Safety Cases are records of identifiers and details such as status and policy categories. Both go to the same bucket in your cloud account, and you can't choose one without the other.